Too many messages make a background agent noisy, and too few leave the user unaware of things that matter to them. For always-on agents, which act without direct supervision, Anthropic advises beginning on the quiet side and letting the agent earn a larger share of the user's attention as time goes on. To find the right balance of message volume, William Hu's guide "Building always-on agents" recommends building evals.